The skills included in the Runway Dev plugin, found in the Claude marketplace, are its guidance component. They cover the use of Runway's official SDKs, and they cover integrating five things: models, Model Routers, Recipes, Workflows and live avatars. They sit alongside the Runway Dev MCP, which connects to the developer's Runway Dev account.